**Q: `anthropic_effective_spend_limits` arguments? And how do I cap the result size?**

This data source in the Anthropic Terraform provider, which reports members' effective spend limits, takes three arguments, and all of them are optional. They are `max_items` (Number), `period` (List of String) and `user_ids` (List of String). The cap you want is `max_items`, the maximum number of items to fetch. If you leave it unset or set it to 0, the data source fetches all items, so 0 does not mean an empty result.

```hcl
data "anthropic_effective_spend_limits" "sample" {
  max_items = 20
}
```

The other two arguments narrow the report by limit period and by member.